**Q: I clicked No on the Windows permission prompt in the Claude Science desktop app. I assume that broke code execution for good?**

It didn't. Python and R cells work whichever answer you give. The one-time Windows permission lets cells run git and Command Prompt scripts and lets PowerShell change folders, and **No** leaves only those features off. Choosing **Yes** has Windows ask for approval, which means an administrator's password if you aren't an administrator. To grant the permission later, use the **Ask Windows now** button under **Settings** > **Permissions**.

All of this applies to the standalone Windows app, which has closed. Access ended on December 16, 2026 (January 8, 2027 for Enterprise), and Claude Science is now in Claude.